During a quarterly review of permissions, a security analyst at a manufacturing company asks whether anyone below Owner level in the firm's Claude Enterprise organization could grant themselves full admin rights.

Yes: anyone who manages Identity & Access can. That permission lets a person turn on Owner access, the beta setting Anthropic announced on October 20, 2026, which gives a custom role an Owner's admin permissions. The person can enable it for their own role too, from the role's Permissions tab in Organization settings > Roles.

Anthropic's advice is to keep the Identity & Access permission to people the organization trusts with it, so the analyst checks who holds it. Someone who turned on Owner access for their own role would get full admin access under the rest of that role's limits, though not what only the Primary Owner can do.